Claude Opus 4.7 is the model that Anthropic's legal industry updates built on. At the time of that release, Anthropic called it "our most capable publicly available model for legal reasoning and long-document work." The new legal connectors and practice-area plugins from the release are open source and available in Claude Cowork, and enterprise admins can enable them in workspace settings.